Rafael keeps an inventory of the add-ons his analytics team uses with Claude. For each one he records how many tools it brings and which areas they cover, and a colleague has just requested a crypto data add-on.

The request is for the CoinDesk Data & Indices Connector. Its Claude marketplace listing names 24 tools in total, covering spot markets, indices, futures, options and news. The prefix of each name shows its group, so Rafael can verify the count himself:

- Spot markets have 6 tools beginning with `fetch_spot_`.
- Indices have 2 tools beginning with `fetch_index_`.
- Futures have 9 tools beginning with `fetch_futures_`.
- Options have 6 tools beginning with `fetch_options_`.
- News has 1 tool, `fetch_news`.

The five groups add up to 24. Futures and options together account for 15 of them. Rafael enters the connector under its marketplace name, "CoinDesk".